**Q: I'm new to Infor M3 and keep running into codes I don't recognize. I'm not a buyer or a planner, though. Can Infor Industry AI for Claude still help someone like me?**

Yes, through its `m3-foundation` component, which is meant for any role. It answers single Infor M3 questions and handles single actions, and it gets new users started with Infor Industry AI. Explaining the system's codes is one of its listed uses: it can tell you what statuses, action messages, warning codes and credit-stop codes mean. So a one-off question about a warning code or an order status belongs with `m3-foundation`. The plugin requires the M3 connector (M3 BE MCP).